A security operations analyst at a biotech startup watches every company laptop through one console, yet she sees nothing of the commands Claude runs during local Cowork tasks. The reason is isolation: when Cowork and unified Claude work locally, they run shell commands and code in an isolated virtual machine on the user's computer. Anthropic's Endpoint Detection and Response (EDR) integration closes the gap. Admins can run their organization's EDR sensor inside that virtual machine, and the sensor reports activity to the same console the security team already monitors. The analyst should note its scope: it covers the virtual machine on the user's computer, not Cowork sessions in the cloud. As of November 5, 2026, the integration was in beta.